# Questions and Answers for Reviewing a Comps Workbook

These answers reflect the comps-analysis skill in the market-researcher plugin of anthropics/financial-services, which guides Claude in building comparable company analyses ("comps") in Excel.

**How can a reviewer tell where a typed-in number came from?**
Each hard-coded input cell should have a comment stating one of two things: the exact data source, or an explanation of the assumption. Cells should also carry hyperlinks where applicable, to SEC filings, data provider pages or reports.

**When is disagreement between data sources a problem?**
The skill flags a variance of more than 10% between sources as a data quality issue. Its other two data quality flags are unexplained missing data and inconsistent time periods, such as quarterly numbers mixed with annual ones.

**Which formulas pull data from elsewhere or format it?**
The skill's reference shows these patterns:

```excel
='Sheet1'!B7             // Reference another sheet
=VLOOKUP(A7, Table1, 2)  // Lookup from data table
=INDEX(MATCH())          // Advanced lookup
=TEXT(B7, "0.0%")        // Format as percentage
=TEXT(C7, "#,##0")       // Thousands separator
```

**Is a workbook wrong if it uses other fonts or colors?**
No, because the formatting checklist is optional and adapts to user preferences. The defaults are white bold text on dark blue #17365D for section headers, black bold text on light blue/gray #D9E2F3 for column headers, light gray #F2F2F2 for statistics rows, and Times New Roman with 12pt headers and 11pt data.

**What happens to a company whose fit remains doubtful?**
It is excluded. In the skill's words, "Better to have 3 perfect comps than 6 questionable ones."